A calendar reminder tells Marcus, who runs systems for a county health department, that the signing certificate on the agency's login service is being replaced. He wonders whether Claude for Government will pick up the change by itself. It won't: a SAML single sign-on connection uses the metadata document that was pasted in, and Claude for Government never fetches that document from a URL.

When the identity provider rotates its signing certificate, a tenant administrator like Marcus has three steps to take. He downloads the new metadata XML from the provider, pastes it into the **IdP metadata XML** field in the SAML section of the Identity and access page, and clicks the **Update** button. The paste must be the full document.